`"Error: Missing required 'location' parameter"` is the kind of content a `tool_result` can carry when Claude makes an invalid call to a client tool on the Claude API. Flag the block as an error and continue the conversation:

```json
{
  "role": "user",
  "content": [
    {
      "type": "tool_result",
      "tool_use_id": "toolu_01A09q90qw90lq917835lq9",
      "content": "Error: Missing required 'location' parameter",
      "is_error": true
    }
  ]
}
```

Claude can then repeat the call with the missing information filled in. In development, improving the tool's `description` values and retrying is the preferred fix.